Destructive operations and secrets are left out of the tool set on purpose in the TypeScript MCP server that wraps Claude Managed Agents sessions, a quickstart in anthropics/claude-quickstarts. Anyone planning to add a tool can check what the project deliberately withholds before writing one. The list is kept as a table in the quickstart's `skill.md` file.